HIPAA eligibility does not extend to outcomes in Claude Managed Agents. Outcomes are the beta feature on Claude Platform that gives a session a definition of finished work and has the agent iterate until it gets there. Their HIPAA status reads "Not eligible," and the restriction is wider than outcomes alone: it applies to all Managed Agents sub-features. The exception for self-hosted Managed Agents under Legacy ZDR is attached to the zero data retention status, and no exception is given for HIPAA.